Windsor.ai for Paid Media, a Claude marketplace plugin, lists pausing, enabling and budget changes for three of its platforms. In TikTok Ads and Microsoft Ads, it pauses or enables campaigns and ad groups and sets budgets; on TikTok Ads it can also pause or enable ads. In Amazon Ads, it pauses or enables Sponsored Products campaigns and sets daily budgets. Claude asks the user to confirm each change.